**Q: Where does fallback logic live for an app that calls Claude through Microsoft Foundry, on the server or in my code?**

In your code. The Claude API's server-side fallback is configured through the `fallbacks` parameter, and Claude in Microsoft Foundry doesn't support it. The replacement is the client-side fallback pattern, which your application implements itself.

Changing the hosting option won't help here. Server-side fallback is unsupported across Foundry as a whole, so a deployment hosted on Anthropic has the same limitation as one hosted on Azure. If your design assumed `fallbacks` would be available, plan on building the client-side pattern for the Foundry version of the app.